clarity-cohort-mix-decomposition is one of the skills in the Clarity Insights Skills - Automations.app plugin on the Claude marketplace. Its listed job is to explain changes in aggregate Microsoft Clarity behavior rates. It separates the rates within each cohort from changes in composition by device, source or page template, and it uses a compatible numerator and denominator to do so.